Per-image limits for Claude vision cover both dimensions and size. No image may exceed 8000x8000 px. The size cap varies by platform:

| Platform | Maximum size per image |
| --- | --- |
| Claude API | 10 MB (base64-encoded) |
| Claude Models on Google Cloud (Google managed) | 10 MB (base64-encoded) |
| Amazon Bedrock | 5 MB (base64-encoded) |
| claude.ai | 10 MB |